**Worked example: one team, several Anthropic clients, one API version**

Consider a team that calls Anthropic's API from a Python service and a TypeScript application, and that also uses the ant CLI, Anthropic's command-line tool. The team wants the client releases that send API version 2026-10-21 by default.

*Step 1: find the right release of each client.* According to Anthropic's changelog, the new major versions are the ones with this default. For this team they are Python SDK 2.0.0, TypeScript SDK 1.0.0 and ant CLI 2.0.0. Once all three are installed, each sends 2026-10-21 by default, even though their own version numbers do not all match.

*Step 2: extend the list if other languages join.* Go SDK 2.0.0 and Ruby SDK 2.0.0 share a number with the Python SDK and the CLI. PHP SDK 1.0.0 shares one with the TypeScript SDK. Java SDK 3.0.0 and C# SDK 13.0.0 complete the eight releases that default to 2026-10-21.

*Step 3: account for what comes with the releases themselves.* Suppose the Python service runs Python SDK 2.0.0 but sends some API version other than 2026-10-21. Two changes still reach it. First, the new majors carry their own breaking changes, meaning changes that can stop existing code from working as before, and these apply whichever API version is sent. Second, the license moved from MIT to Apache 2.0 with these releases, again regardless of the API version. Both points hold equally for the team's TypeScript SDK 1.0.0 and ant CLI 2.0.0.